The stack behind a chess-training app is healthy again: a volume was removed, PostgreSQL restarted, and requests succeed. The outage began when an agent's analysis command kept writing position files until no space remained.

Recovery on a Docker Compose deployment of self-hosted Claude Managed Agents isn't finished at this point. A command from an agent that filled the disk can run again, and session volumes share that disk with the database. So interrupt the responsible session immediately.

Next, free more space. Copy the files you need, archive finished sessions, export `COMPOSE_PROJECT_NAME` if the project name is custom, and run this from the directory with `docker-compose.yml`:

```bash
docker compose exec sandbox cma-clean-workspaces now
```

It permanently deletes volumes of sessions that are archived or past the idle limit. Avoid pruning volumes, which can delete live sessions' files.